# The visual vocabulary of an agent view row

Claude Code's agent view (`claude agents`, in research preview) lists background sessions one per row. A row carries several independent signals, and each answers a different question.

The icon's color and animation report the session's state. An animated icon means Working: Claude is running tools or generating a response. Yellow means Needs input. A dimmed icon means Idle, so the session has nothing to do and is ready for your next prompt. Green marks Completed, a task that finished successfully, and red marks Failed, a task that ended with an error. Grey means Stopped.

The icon's shape is a second signal with its own meaning:

| Shape | Meaning |
| :- | :- |
| `✻` or animated `✽` | The process is running, or the session needs your input |
| `∙` | The process has exited |
| `✢` | A `/loop` session is asleep between iterations |

A `✢` row also displays how many times the loop has run and a countdown. A `∙` row is still usable. You can peek at it, which shows recent output without opening the full conversation, and replying or pressing `Enter` makes Claude restart the session from its saved conversation. Because shape and color are separate, one completed session may show `✻` while another shows `∙`.

Two further marks say nothing about state. The session's name takes its tint from the `/color` command run in that session, and the tint carries over when you background a session with `←` or `/background`. At the right edge, a `#N` or `!N` label can appear. That label links to the session's pull request or merge request and does not belong to the state icon.